**Q: Am I right that Datadog still wants agent output to be small enough for a person to understand, even with all its automated verification?**

Yes. Among the best practices that the Datadog team shared in Anthropic's July 21, 2026 article on Temper, its kernel for verifying and deploying agent-written specifications, one is a test question: can a human hold each artifact in their head and comprehend it? The team's warning is, "If not, you're back where you started." It advises keeping every generated piece small enough to reason about. This matches the idea behind Temper itself, which is that each artifact should be small enough to fit in a person's head.